**Modified binaries and old versions ignore central policy**

When a developer runs a Claude Code release from before server-delivered configuration existed, the organization's policy is never downloaded or applied on that installation. A developer who is able to run an altered build of Claude Code can likewise get past every control enforced on the client. Both gaps affect server-managed settings, which Owners on Teams and Enterprise plans configure in the claude.ai console.